The `filename:` keyword of `Anthropic::FilePart.new` names an upload whose data is already in memory. It appears in Ruby code that sends content to the Claude Files API from a variable, alongside `content_type:` for the MIME type. The content itself is the first argument, and a `String` there is uploaded as the file's contents. `client.files.upload` needs Anthropic Ruby SDK 1.64.0 or later and no beta header.

```ruby
content = "Ship the release on Friday."

file = client.files.upload(
  file: Anthropic::FilePart.new(content, filename: "notes.txt", content_type: "text/plain")
)
```